Hana, a data analyst working through the Claude Academy course "Introduction to Model Context Protocol", has filled in her wrapper's methods in Python. Now she is unsure how to create the object, how to tell it which server script to use, and where to close the connection afterward.

The course's custom `MCPClient` class, which wraps the Model Context Protocol (MCP) Python SDK session, is used as an async context manager, meaning it goes in an `async with` block. It takes a `command` and a list of `args` for the server:

```python
async with MCPClient(
    command="uv", args=["run", "mcp_server.py"]
) as client:
    result = await client.list_tools()
    print(result)
```

Here `command` is `"uv"` and `args` is `["run", "mcp_server.py"]`. Inside the block, Hana awaits methods on `client`. She writes no separate shutdown step here, since the class handles connection cleanup automatically.